One user message with two blocks is enough to get a PDF summarized through the Claude API: the document and the instruction. With the Anthropic Go SDK, the instruction is `anthropic.NewTextBlock("Summarize this document")`. The document block is built from the file's bytes after base64 encoding, using `anthropic.NewDocumentBlock` with `anthropic.Base64PDFSourceParam`. Both blocks are arguments to the same `anthropic.NewUserMessage` call.

```go
b64 := base64.StdEncoding.EncodeToString(pdfBytes)
response, err := client.Messages.New(context.Background(), anthropic.MessageNewParams{
    Model:     "claude-opus-5-6",
    MaxTokens: 16000,
    Messages: []anthropic.MessageParam{
        anthropic.NewUserMessage(
            anthropic.NewDocumentBlock(anthropic.Base64PDFSourceParam{Data: b64}),
            anthropic.NewTextBlock("Summarize this document"),
        ),
    },
})
```